A team lead tracks what her coding sessions cost each week. After an update, the figure shown for similar work on Sonnet 5.5 dropped, and she wants to know whether the display is wrong.

The drop can come from a pricing update in Claude Code 2.1.296. That release changed its cost figures to price Sonnet 5.5 cache reads at $0.10 per million tokens, where it had used $0.20. Ten million cache-read tokens on Sonnet 5.5 thus count as $1 instead of $2.

Four places use the new rate: the `/cost` command, the status line, the `--max-budget-usd` flag and the SDK's cost figures. When she compares numbers from before and after 2.1.296, she should allow for the halved rate. The figure belongs to Sonnet 5.5 alone, because the price of a cache read differs by model.